# Troubleshooting: `autoCompactWindow` doesn't make a Claude Code subagent compact earlier

**Symptom.** You added `autoCompactWindow` to a subagent's frontmatter so that it compacts its context sooner, and nothing changed.

```yaml
---
name: log-reader
description: Reads long log files and reports the errors it finds
autoCompactWindow: 200000
---
```

Work through these checks in order.

1. **Version.** The field needs Claude Code v2.1.296 or later.

2. **Value.** It must be a token count of at least `100000`, written as a plain integer such as `200000`. To learn whether Claude Code ignored what you wrote, start it from your shell with `claude --debug`, then search the debug log for `invalid autoCompactWindow`.

3. **Inherited window.** Without the field, the subagent inherits an auto-compact window, the threshold that its context approaches before compaction triggers. A value that isn't below the inherited window changes nothing. Choose a number under that window that is still `100000` or more.

4. **How the subagent is running.** If you run the whole session as this subagent, with `--agent` or the `agent` setting, the field has no effect. In that case set the session's auto-compact window instead.

5. **The environment variable.** Check whether `CLAUDE_CODE_AUTO_COMPACT_WINDOW` is set. If it is, three values compete and the lowest wins: the frontmatter value, the model's context window, and the variable's window. A variable set below `200000` would therefore decide the window for the `log-reader` above. The version matters here too, because before v2.1.312 the field did nothing while the variable set the window.